**`ant apply` can't work out what `vault.yaml` is. Is my file broken?**

Possibly, but the tool may be the problem instead. In the Sentry autofix quickstart for Claude Managed Agents, two things produce this failure. The first is that `vault.yaml`, which describes the vault that holds the Sentry credential, has lost the line that names its resource type:

```yaml
type: vault
```

Put that line back. The second is an `ant` CLI older than 1.34, the first release whose `ant apply` manages vaults. If the line is already there, upgrade `ant`.